Writing a small HTTP wrapper is the first task for a contractor hired by a dairy cooperative that uses Claude Enterprise. The wrapper will feed staff engagement figures into the cooperative's reporting database, and he needs to decide what to hard-code as the base address and which headers every call shares.

For the Claude Enterprise Analytics API, all endpoints live under one prefix:

```
https://api.anthropic.com/v1/organizations/analytics/
```

A cURL request to any of them needs two headers. The `x-api-key` header carries the Analytics API key, which the cooperative's primary owner creates in claude.ai with the `read:analytics` scope. The `anthropic-version` header states the API version. His wrapper can set the prefix and both headers once, then append the endpoint path for each report. A Console Admin API key (`sk-ant-admin01-...`) does not belong in that header, since it cannot call this API.